**Worked example: a PDF that expires after one day**

Suppose a Go program produces `report.pdf` each morning and asks Claude about it during that day only. The file can be uploaded to the Claude Files API with an expiry, using the Anthropic Go SDK (1.65.0 or later, through `client.Files` with no beta header).

The expiry is set by the `ExpiresInSeconds` field of `anthropic.FileUploadParams`. One day is 24 × 3,600 = 86,400 seconds. The field accepts a whole number from 3,600 (1 hour) to 7,776,000 (90 days), so 86,400 is in range. The value is wrapped in `anthropic.Int`.

```go
report, err := os.Open("report.pdf")
if err != nil {
    log.Fatal(err)
}
defer report.Close()

temporary, err := client.Files.Upload(ctx, anthropic.FileUploadParams{
    File:             anthropic.File(report, "report.pdf", "application/pdf"),
    ExpiresInSeconds: anthropic.Int(86400),
})
if err != nil {
    log.Fatal(err)
}
fmt.Println(temporary.ID, temporary.ExpiresAt)
```

The last line prints two values. `temporary.ID` is the `file_id` that later message requests use to point at the report. `temporary.ExpiresAt` is the time at which the file expires. The countdown starts at the upload, so a report uploaded at 08:00 expires at 08:00 the next day.

Now suppose that someone decides at noon that the report is needed for a week. The existing file can't be adjusted, because an expiry can't be changed after upload. A message request that references `temporary.ID` after the file has expired fails, so the number of seconds has to be chosen correctly when `Upload` is called.